**`There's an issue with the selected model` in Claude Code**

```text
There's an issue with the selected model (claude-...). It may not exist or you may not have access to it. Run /model to pick a different model.
```

This error means that the configured model name wasn't recognized or that your account lacks access to it. The trailing hint varies by surface. In the interactive CLI, run `/model` to choose among the models available to your account. In non-interactive mode (`-p`), the hint reads `Run --model`; pass `--model` with a valid alias or ID, or set `ANTHROPIC_MODEL`.